A support ticket reaches Yuki: a customer's cart widget in Claude turned "Superseded" although Claude had rendered it only once in that chat. The customer mentions having opened another cart in a different conversation in a second tab.

Yuki's widget is an MCP App that retires older copies through a `BroadcastChannel` with a fixed name, and its resource sets a fixed `_meta.ui.domain`. With a fixed domain, the iframe origin can be shared across conversations and tabs for that connector. Where it is shared, widgets in different conversations meet on the same channel, and one can supersede another.

Without `ui.domain`, the default, Claude derives the origin from the conversation and connector, which confines the broadcast to one conversation. If Yuki must keep the fixed domain, her server can generate a scope key, return it in `structuredContent`, and have the widget append it to the channel name.